**What happens to memory when a self-hosted session finishes?**

*Session ends. Are the agent's last memory edits saved?*

They are saved if they upload in time. For Claude Managed Agents (beta) in a self-hosted sandbox, your worker performs one final sync between the local memory directories and their memory stores. Two events trigger it: the session ending, or the session staying idle for the worker's idle limit, which defaults to 60 seconds.

The final sync can run for up to 60 seconds, and any change that hasn't been uploaded by that point is lost. Once it is over, the worker removes the store directories it created in the sandbox.